Cloud account linking, which lets Anthropic match user profile IDs from an AWS account or Google Cloud project to a platform's end customers, carries two risks. It can end access that Anthropic gave the account or project earlier, a data retention exemption being one example, and the platform has no way to unlink on its own afterward. If the account or project already has access of its own, the platform asks its Anthropic account team before it links.